**Batch jobs are still inference, so one IAM action should govern both kinds of model call on Claude Platform on AWS. Correct?**

No, there are two actions. `CreateInference` authorizes `POST /v1/messages`, the synchronous route, and `CreateBatchInference` authorizes `POST /v1/messages/batches`. IAM evaluates them independently, so a Deny on either one leaves the other path available to a principal whose Allow policy includes it. To shut off every model call, name both in the Deny. This example does so for one workspace:

```json
{
  "Version": "2012-10-17",
  "Statement": [
    {
      "Effect": "Deny",
      "Action": [
        "aws-external-anthropic:CreateInference",
        "aws-external-anthropic:CreateBatchInference"
      ],
      "Resource": "arn:aws:aws-external-anthropic:us-west-2:123456789012:workspace/wrkspc_01AbCdEf23GhIj"
    }
  ]
}
```

A Deny-only policy grants no permissions, so it is attached alongside whichever Allow policy the principal needs for its other work.